Claude Tag threads are public to the Slack channel they live in. A person who tags Claude in should assume that everyone in the channel can read the thread, and that assumption covers the thread's checklist and its results as well as the messages. Anything personal belongs in a direct message (DM) rather than in the channel thread.